**Q: I gave the Python Agent SDK my own location for the Claude Code CLI, and now it fails and prints that location back at me. What's it telling me?**

The file you pointed it to is missing. When you set `ClaudeAgentOptions(cli_path=...)` in the Python Claude Agent SDK and no file is at that location, connecting raises a `CLINotFoundError`, and the message includes the path you configured:

```
Claude Code not found at: /your/configured/path
```

Use the printed path for two checks. First, confirm that a file exists at exactly that location. Second, confirm that the file is the `claude` executable. If either check fails, update `cli_path` so that it points at the real executable.